A legal technologist supporting several faculty members wants to know which setup answers carry over between Anthropic's claude-for-legal plugins and which must be given in each one. The cold-start-interview skill in the legal-clinic plugin draws the line. The shared company profile, `~/.claude/plugins/config/claude-for-legal/company-profile.md`, holds practice setting, company name, industry, what the company sells, size, jurisdictions, regulators, risk appetite and escalation names. If that profile exists, the skill says these should not be asked again, since the other legal plugins read the same file.

Plugin-specific questions stay per-plugin. The skill's examples are playbook positions, review framework, house style and supervision model. A professor with an existing profile therefore skips the questions about jurisdictions and regulators but still chooses the clinic's supervision model during legal-clinic setup.